The Claude Code Migration Kit's dependency-map prompt ends with Claude stopping for sign-off. Claude shows the counts, the cycle list at both file and package granularity, and the file paths, but not the whole map. Nothing downstream is built until the human approves. The report closes with an estimated duration for the next step, the gap inventory, given in wall-clock and active-attention minutes and derived from the counts just gathered.